A blanket row in the `anthropic_beta_rbac_role_permissions` data source of the public beta Anthropic Terraform provider is a permission whose `action` is `capability_access_all` or `capability_access_all_ga`. The data source's documentation gives a warning about these rows. A consumer that enumerates a role's per-feature grants should treat a blanket row as granting every product-feature entitlement it covers; otherwise the consumer will under-report the role's effective access.